**Aren't aggregate scores enough to choose the next fix?**

*I've run evals for years. My summary table shows which category of my Claude app is weakest, so I planned to pick each change from that and skip the individual runs.*

Summary statistics are a poor basis for that choice. Hill-climbing, meaning repeated rounds of improving a Claude-powered app against a fixed eval, depends on reading the actual transcripts rather than pattern-matching on aggregates. "Read the failures" is a step of its own in the loop that `/claude-api hillclimb` follows, placed between running the eval and editing the codebase. Once your table points at a weak category, open the failing transcripts there and decide on the change from what they show.